**Our environment already has a host allowlist. Is there any harm in leaving the vault credential's own networking unrestricted in Claude Managed Agents?**

Yes. An environment variable credential in a Managed Agents (beta) vault has its own `networking` setting, which determines where the real secret replaces the sandbox's placeholder. With `unrestricted`, the substitution happens on requests to any host the environment lets the sandbox reach, including hosts that have nothing to do with that key.

Set it to `limited` and name the exact hosts the key is for. Stay away from wildcards, shared-hosting domains, and hosts that echo request headers. Responses come back to the sandbox unredacted, so a host that returns the secret hands it to sandbox code.